# Notice to integration owners: our self-hosted Claude Managed Agents server is moving to 0.20.0

*A sample message from a platform team whose server runs 0.16.0.*

If your application or service depends on our self-hosted Claude Managed Agents server, find the items below that match your code and reply when they're done.

**You set permissions on memory stores.** Search for a numeric `access` value. Releases after 0.16.0 swapped what the numbers mean, so the same request grants the other permission and returns no error. Send the string `read_only` or `read_write`.

**You read event streams.** Releases after 0.16.0 began closing a stream that has carried no event for 10 minutes. You get no error, and the turn might still be running, so don't treat a closed stream as a finished turn. Reconnect and list past events. Until every client does this, we will raise `limits.event_stream_idle_timeout` on the server.

**You answer calls to custom tools.** Releases after 0.17.0 stopped allowing custom tool names that start with `ant__`, and an agent with such a tool can't start sessions. The agent's owner renames the tool in a new agent version, and coordinators and clients move to that version. Accept both the old and the new name until existing sessions end.

**You verify agent tokens.** For upgrades from 0.17.0 or earlier, update your rules for the new claims. Otherwise, a deny rule on `sub` lets tokens through.

**You sign in through GitHub Actions or Google.** Other organizations share those issuers, so we must limit who gets a role. Without that limit, the server might not start, or strangers might be able to sign in. Tell us who on your team needs a role.